Claude on Amazon Bedrock (`bedrock-runtime`) is the offering for the `InvokeModel` and `Converse` APIs and for SDK clients such as `AnthropicBedrock`. Its name differs by one word from Claude in Amazon Bedrock (`bedrock-mantle`), which is the offering for the Messages API at `/anthropic/v1/messages`. Both are cloud platform paths to Claude, so code using either one authenticates with the cloud platform's credentials.